An accountant helping with the Skills Cookbook in anthropics/claude-cookbooks has been asked to supply numbers for a new notebook example. He is unsure where they belong, which format to use, and how large the files may be.

The guide `skills/CLAUDE.md` answers each point under creating sample data. Realistic financial data goes in `sample_data/`, the folder that holds the cookbook's financial datasets. Tabular data should be CSV and structured data should be JSON. Files need headers and proper formatting. Notebooks reference the data with pandas. File sizes should stay reasonable, which the guide puts at under 100KB.

For the accountant, a table of monthly figures would therefore become a CSV with a header row, saved in `sample_data/`, kept below 100KB and loaded in the notebook with pandas.